Thinking blocks from previous assistant turns are handled differently by model when you call Claude's token counting endpoint (`client.messages.count_tokens` in the Python SDK). On a model that keeps all prior turns, those earlier thinking blocks count toward the input tokens. On a model that keeps only the last turn, the API strips them, and they add nothing to the count. The `input_tokens` value for a multi-turn conversation therefore depends on which kind of model you name in the request.